The Common Room plugin's Contact Signals guide includes "Support ticket opened" among the activity signals that it interprets for contact research. According to the guide, an opened ticket shows that the contact is experiencing friction, and it labels the moment an "empathy opportunity". The guide is a reference file in the contact-research skill of this partner-built plugin, which is kept in Anthropic's knowledge-work-plugins GitHub repository.